`async_tools` set to `{type: "enabled"}` on a Claude Managed Agents (beta) scheduled deployment gives async tools to the session of every run. New deployments should set it. One consequence needs attention: async tools change how a client answers calls. In the JSON body of the create request, the field is written as follows:

```json
"async_tools": {"type": "enabled"}
```